**Q: I assumed the filtering step in Reg Monitor goes out to the web or Google Drive to judge whether a rule matters. Is that how it works?**

It doesn't. In Reg Monitor, the regulatory-feed Managed Agent template in Anthropic's claude-for-legal repository, `materiality-filter` is pure computation over two inputs: the JSON returned by the `feed-reader` worker and the regulatory-legal configuration on disk. It has no MCP and no web access. It shares a tier with the orchestrator, the agent that routes work and handoffs. That tier does not touch untrusted documents and has the `Read`, `Grep`, `Glob` and `Agent` tools. The gdrive connector is listed for the tier, but it is available to the orchestrator only.